The policy-monitor skill in Anthropic's privacy-legal plugin (anthropics/claude-for-legal) calls for adding fields to the practice profile that record the location and last-updated date of each surface where privacy commitments appear. With those fields, the sweep checks every surface against the current privacy policy and flags divergence. A sample flag reads: "Privacy policy updated [date]. App Store label last updated [earlier date] — may not reflect the new data category. CMP last configured [date] — verify cookie purposes match the policy." CMP stands for consent management platform.